The certification course for Claude on Google Cloud is complimentary and teaches how to deploy Anthropic's Claude models on Google Cloud, from setup to production. Its topics are building agents, implementing tool use, and setting up RAG (retrieval-augmented generation). Learners earn a certificate upon completion. Anthropic lists the course among the training and resources on its Claude on Google Cloud page.